A patch-writing bot drafts fixes with one model and asks another for a second opinion. Its developer upgraded the drafting model to Claude Mythos 5.2, left the consulted model on Claude Mythos 5.1, and now gets a 400 error.

The bot uses the advisor tool, which is in beta: the working model is the executor, and the consulted one is the advisor. An advisor must be at least as capable as its executor. A Claude Mythos 5.2 executor therefore takes only Claude Mythos 5.2 or Claude Fable 5.2 as advisor, and rejects Claude Mythos 5.1 and Claude Fable 5.1. A Claude Fable 5.2 executor has the same two choices.

The fix is setting `model` in the advisor tool definition to `claude-mythos-5-2` or `claude-fable-5-2`. That edits `tools`, so it belongs in new conversations; sending earlier thinking blocks back afterward returns a 400 error unless `prefix_mismatch_behavior` is `"drop_block"`.